**Is proving the check free?**

No: verifying that the Claude API really tests `thinking` blocks against the history sent with them means calling the model, and those calls carry the model's normal price. The outlay is three brief requests, one to mint a block and two to replay it. Anyone running it for someone else should name the cost and get approval first. With the id of a preserved-thinking model (Claude Opus 5.5, for example) filled in, the Python command is:

```text
python3 shared/preserved-thinking-migration/drop_block_probe.py --self-test --model <the target model id> --yes
```